The `format` keyword on a string has ten supported values in Claude structured outputs schemas: `date-time`, `time`, `date`, `duration`, `email`, `hostname`, `uri`, `ipv4`, `ipv6`, and `uuid`. The list is the same for JSON outputs and for strict tool use (`strict: true` on tools). Some schema rules and limits differ on Claude 5.5 and earlier models.

```json
{
  "type": "object",
  "properties": {
    "due": { "type": "string", "format": "date" },
    "link": { "type": "string", "format": "uri" }
  },
  "required": ["due", "link"],
  "additionalProperties": false
}
```